**Checking that a notification really came from Zoom**

Olu, a platform engineer at a recruiting firm, has a public endpoint that receives Zoom event messages. Anyone could post to it, so he wants to reject messages that Zoom did not send.

The chaining example in the partner-built Zoom plugin (REST API + webhooks guide) verifies a signature. It builds the message `v0:{x-zm-request-timestamp}:{raw body}`, computes its HMAC-SHA256 hex digest using `ZOOM_WEBHOOK_SECRET` as the key, prefixes `v0=`, and compares the result with the `x-zm-signature` header.

```js
function verifySignature(req) {
  const ts = req.headers['x-zm-request-timestamp'];
  const sig = req.headers['x-zm-signature'];
  const msg = `v0:${ts}:${req.rawBody || ''}`;
  const expected = `v0=${crypto.createHmac('sha256', process.env.ZOOM_WEBHOOK_SECRET).update(msg).digest('hex')}`;
  return sig === expected;
}

// inside the /webhooks/zoom handler
if (!verifySignature(req)) return res.status(401).send('invalid_signature');
```

`req.rawBody` is the unparsed request text, which the example captures while Express reads JSON. A mismatch ends the request with 401 `invalid_signature` before any meeting state changes.